**`ANTHROPIC_API_KEY` approval in Claude Code**

`ANTHROPIC_API_KEY` is the environment variable that holds an API key for Claude Code, but setting it is not enough by itself. Claude Code prompts once, on first use, to ask whether to trust the key. Only after you approve does the key take precedence over any OAuth session. A key that has not been approved is one common cause of a "Not authenticated" error.